**Q: Fedora user here. Can I get Claude Code through dnf, and do I have to import a GPG key by hand first?**

Yes to dnf, on both Fedora and RHEL, and there's no manual import. Create the repo file and install from the `stable` channel:

```bash
sudo tee /etc/yum.repos.d/claude-code.repo <<'EOF'
[claude-code]
name=Claude Code
baseurl=https://downloads.claude.ai/claude-code/rpm/stable
enabled=1
gpgcheck=1
gpgkey=https://downloads.claude.ai/keys/claude-code.asc
EOF
sudo dnf install claude-code
```

On first install, dnf downloads the signing key itself and asks you to confirm it. Accept only after checking that the fingerprint is `31DD DE24 DDFA B679 F42D 7BD2 BAA9 29FF 1A7E CACE`.

To receive each release as it ships, use `baseurl=https://downloads.claude.ai/claude-code/rpm/latest` instead. Updates aren't automatic through Claude Code; run `sudo dnf upgrade claude-code`.